Developers who want code intelligence and analysis for a Rust project inside Claude Code can get it from the official Rust language server, which is called rust-analyzer. The piece that connects this language server to Claude Code is a plugin in the Claude plugin marketplace, and its name is Rust Analyzer LSP.